A food-delivery backend handles each order across several services, one of which asks Claude to summarize special instructions. The developer wants the Claude call connected to the order's trace. Today he matches timestamps by eye.

OpenTelemetry API tracing on Claude Platform supports `traceparent` propagation. In tracing, `traceparent` carries trace context from one service to the next, which is the link he has been rebuilding manually. API tracing itself is set up by adding a destination through the Admin API or the Console.

He should also learn how delivery behaves before relying on the data. API tracing has delivery rules, limits and delivery errors, and those are the things to check if expected traces are missing. Propagation and delivery are both described at `https://platform.claude.com/docs/en/manage-claude/opentelemetry/api.md`.